**Q: How should I word my request so the notes Claude saves to Apple Notes are easy to scan on a small screen?**

Apple Notes may need a different structure than a normal file output, so state the formatting you want when Claude for Desktop on a Mac writes there through its "Read and Write Apple Notes" extension. Ask for three things:

- HTML breaks for spacing between lines and sections
- abbreviations to keep the note brief
- priority for quick-reference information, so it views easily on mobile

A line like this at the end of your prompt covers the first two: "To ensure correct formatting in my notes, use HTML tags to create natural line breaks. Use abbreviations and concise language so the note isn't overly long."